Projected service account tokens are the Kubernetes credential that lets a self-managed cluster authenticate to the Claude API through Workload Identity Federation (WIF). Each one is an OIDC JSON Web Token (JWT) that the cluster signs for a pod, and the cluster's API server plays the role of OIDC issuer. Self-managed clusters such as kubeadm, k3s, OpenShift and on-premise distributions all work this way. The mechanism belongs to Kubernetes itself, so every distribution uses it.